To judge whether his recorded chats are worth replaying, the developer of a home-renovation estimator opens each file and searches for reasoning by eye.

The `drop_block_probe.py` script, which replays captures against the Claude API's preserved-thinking check, has three guards that replace this chore. Preserved thinking binds each `thinking` block to its conversation on models such as Claude Fable 5.2 and Claude Haiku 5.5, so a useful capture must replay blocks from such a model.

```text
python3 shared/preserved-thinking-migration/drop_block_probe.py captures/ --dry-run
```

First, `--dry-run` sends nothing and prints how many thinking blocks the probe will replay. Second, the probe warns when a conversation's maximum replayed-thinking count is zero. Third, it prints the model ids found in the capture, so he can confirm that the chats were recorded on his target model.